**An edit that costs twice**

Rewriting early content in a conversation with Opus 5.5 tends to do double damage: the prompt cache restarts, and the `thinking` blocks after the edit become invalid. The overlap holds for most such edits, though the two rule sets are very nearly rather than exactly the same. Teams that stopped modifying sent content in order to protect their Claude API cache hits have, at no additional cost, met the demands of preserved thinking as well.